**Worked example: an unattended maintenance job on Claude Fable 5.1**

A user tells an agent running Claude Fable 5.1: "Update the retry settings in all three services, then confirm that each passes its checks." The system prompt holds both of Anthropic's recommended additions for finishing tasks: the autonomy block, which tells the model to work without asking about requested steps, and the "Delivering work" block, which makes the request the scope. Here is what those instructions call for at each point.

**A check fails with a familiar error.** The message resembles a failure that a restart usually clears. Before any command that changes system state, such as a restart, delete, or config edit, the autonomy block has the model verify that the evidence supports that particular action. A signal that looks like a known failure may come from something else.

**The third service is inaccessible.** Only the user can grant access. The "Delivering work" block has the model finish the other two services in full and state exactly what it omitted and why.

**One setting is unspecified.** The model first does everything that doesn't hinge on the answer, then states the assumption it made. If a wrong guess would be unsafe or would make the work useless, it instead asks at the end of a turn that also delivers the progress.

**An untidy file turns up.** Cleanup that nobody requested belongs in a closing suggestion, and the file stays unchanged.

**The draft reply ends "I'll rerun the checks."** The autonomy block's self-check treats that as a promise about undone work, so the model runs the checks with tool calls. A long session is no reason to stop; the turn ends here because only the user's input remains.